Marisol runs a small dog-walking business and types "the Hendersons moved their walk to Thursday" into Claude for Android. Claude replies in text, but no card appears, so she copies the wording into her messaging app by hand.

Claude for Android can draft messages, create calendar events and set timers through a phone's own apps on all Claude plans, and it offers a card when it determines that an action would help. When it doesn't offer one, there are three things to try. First, Marisol should make sure she is running the latest version of Claude for Android. Second, she should be more specific about wanting to send a message, create an event or set a timer, for example "Draft a message to the Hendersons confirming Thursday's walk." Third, she can restart Claude for Android and try again.